The developer of a wedding-venue finder is planning infrastructure and asks which of Anthropic's machines will open venue websites when Claude checks available dates. None will. With the browser use tool on Claude Platform (`browser_toolset_20260801`), Claude doesn't operate the browser, and nothing runs on Anthropic's side.

The work is an agent loop inside the application. A supported model such as `claude-opus-5-6` returns member tool calls, meaning requests for individual operations like `navigate` or `read_page`. The executor, which is the application code that drives the browser, performs them and returns `tool_result` blocks. The exchange repeats until Claude answers the user in text. The venue finder therefore has to supply its own browser automation and executor. The Python and TypeScript SDKs offer a browser toolset class in beta, and the tool isn't currently available in Claude Managed Agents.